Suppose a Claude Managed Agents (beta) session started with its agent toolset on `always_allow`, and you then switch the agent to `always_ask`. The running session carries on under its original toolset configuration, and only later sessions pick up the new permission policy. The operation that alters policies for the session already in progress is an update to the session's own tools.